**Which system does `query` talk to?**

A bare name like `query` says nothing about its target once a Claude Managed Agents (beta) agent has custom tools for several services or resources. Writing `db_query` settles that the database is meant, and `storage_read` does the same for storage. With the resource in front, Claude's selection remains unambiguous while you keep adding tools. The practice of prefixing tool names with their resource is called namespacing.